# Code review: adding `reuse` to a Claude Approvals policy

A teammate proposes this `.claude/approvals.yml`, so that Claude Approvals keeps approvals when authors rebase:

```yaml
version: 1
rules:
  - purpose: "Everything takes two people."
    paths: ["**"]
    verdict: { claude: comments, seats: 2 }
    reuse:
      seats: "claude/diff <= same_intent"
  - purpose: "The payments API takes a payments owner."
    paths: ["services/payments/api/**"]
    verdict: { claude: comments, seats: [{ count: 1, from: acme/payments }] }
```

**On the condition: good.** The `reuse` key says what continues to count after a push changes the diff, and `claude/diff` rates the change since the approval. Since no other classifier appears in this `seats` condition, it can keep approvals that GitHub dismisses at a push, and approvals whose commit a force-push replaces while changing the diff (rebase, amend, squash).

**On the second rule: add the key.** A file under `services/payments/api/` matches both rules, and only one has `reuse`. Before relying on it, write `reuse` on each rule that matches the files.

**On `seats: 2`: exclude authors.** `seats` is the number of accounts a rule requires, and authors can count without approving. With approvals being kept, someone who counted that way at an earlier commit can go on counting. Two such authors would fill both seats with no approval from anyone. Change the verdict, and do the same in any override added later:

```yaml
    verdict: { claude: comments, seats: [{ count: 2, from: [humans, "!pr/authors"] }] }
```

**On protected files: add rules.** As written, an author could collect an approval, then edit a protected file and merge that edit with no human having reviewed it. Adding a rule for that file stops the earlier approval from counting.